`display_name` is a read-only String attribute of the `anthropic_beta_skill` data source in the Anthropic Terraform provider. It is a human-readable, single-line label for the Skill, with a maximum of 255 characters. The attribute is always set: if it was omitted when the Skill was created, it is derived from the `name` in the SKILL.md frontmatter. It is not unique.

```terraform
variable "skill_id" {
  type = string
}

data "anthropic_beta_skill" "example" {
  skill_id = var.skill_id
}

output "label" {
  value = data.anthropic_beta_skill.example.display_name
}
```